Search through the Evernote MCP server, the connector between an Evernote account and AI tools, covers more than typed notes. Its Claude marketplace listing says that search reaches text inside scanned documents, photos and images, and inside transcribed audio and video. As a result, handwritten pages, whiteboard shots, receipts and recorded meetings are all searchable alongside written notes. The listing titles this feature "Find what you never typed."